`thinking-binding-controls-2026-08-01` is the beta header to send when a Claude Sonnet 5.6 conversation can't avoid an edit to earlier turns. With it, set `prefix_mismatch_behavior` (Java, PHP: `prefixMismatchBehavior`; C#, Go: `PrefixMismatchBehavior`) and keep the setting until the conversation ends:

```json
"thinking": {
  "type": "adaptive",
  "block_binding": { "prefix_mismatch_behavior": "drop_block" }
}
```

The API then drops thinking blocks that fail its check for changes to earlier content, and lists them in the top-level `input_transformations` array (Java, PHP: `inputTransformations`; C#, Go: `InputTransformations`). Use this only as a stopgap, because dropped blocks can raise output tokens.